**Domain by flag, ID by environment: starting the MCP tunnel services**

In the reference Compose file for a Claude Enterprise MCP tunnel, the tunnel's domain and its ID travel to the two long-running containers by different routes. The domain arrives as the argument `-tunnel-domain=${TUNNEL_DOMAIN:?}`, next to `-config=/etc/mcp-gateway/config.yaml`, and the service that takes both is `mcp-proxy`. The ID arrives in an environment variable, `TUNNEL_ID`, and the service that receives it is `tunnel-client`, whose command is `["connect", "--config=/etc/tunnel-client/config.yaml"]`. The restart policy is the same for the pair: `restart: unless-stopped`.